The advisor tool entered beta on the Claude API on April 9, 2026. It paired two models: a faster executor model, and a higher-intelligence advisor model that provided strategic guidance mid-generation. The target was long-horizon agentic workloads, which got close to the quality of using the advisor alone while the bulk of token generation happened at executor-model rates. Requests had to include the beta header `advisor-tool-2026-03-01`.